Tool search on the Claude Platform pairs well with a split catalog: the agent's core tools stay loaded, and the added definitions are marked `defer_loading`. Anthropic arranged a Claude Sonnet 5 triage agent this way on August 19, 2026, with its two own tools always loaded and prompt caching on. For totals of 7, 17, 52, 102, 252 and 502 tools, the cost stayed between $0.55 and $0.56 per run, about 45% below loading everything at 502. One limit applies: no run called the tool search tool or any deferred tool.